# Plugin Marketplaces in the Claude API: The Five Operations

A plugin marketplace is where Plugins live. The Claude API reference documents the endpoints for working with marketplaces in its beta organization part, and all of them sit under the path `/v1/organizations/plugin_marketplaces`. There are five operations: listing marketplaces, getting one marketplace, updating a marketplace, validating a marketplace repository, and validating a marketplace archive. This passage concentrates on the first three.

**Listing.** List Plugin Marketplaces is a GET request on the base path:

```
GET /v1/organizations/plugin_marketplaces
```

The results come newest first. They cover two kinds of marketplace, those that belong to the organization and the personal ones that belong to its members.

**Retrieving.** Get Plugin Marketplace adds an ID to the path and returns the single marketplace that has it:

```
GET /v1/organizations/plugin_marketplaces/{marketplace_id}
```

**Updating.** Update Plugin Marketplace uses the same path as retrieval, with POST as the method:

```
POST /v1/organizations/plugin_marketplaces/{marketplace_id}
```

Its job is to set the default installation setting of a marketplace, and it applies to the organization's own marketplaces. That scope is narrower than the scope of the list, which also shows members' personal marketplaces. Once the default is set, every Plugin in the marketplace that lacks a setting of its own takes the default as its organization-wide setting. The rule reaches forward in time as well, since Plugins added to the marketplace later receive the default on the same terms.